**Reading SDK logs on Node.js and Bun**

While debugging a Claude API call on Node.js or Bun, you may see headers and bodies in the log but find `messages` collapsed to `[Array]`. Those runtimes abbreviate nested values when the Anthropic TypeScript SDK writes to its default destination, `globalThis.console`. A different destination is possible, since most logging libraries work, including consola, signale, @std/log, bunyan, winston and pino. Check what yours displays, because some (pino is one) leave out headers and bodies and show just the message text. The client option that installs a replacement is `logger`.